**`default_config` and `configs` both have an `enabled` key. How do they interact in `agent_toolset_20260401`?**

In Claude Managed Agents (beta), `agent_toolset_20260401` is a toolset entry in an agent's `tools` list. Its `default_config` object holds toolset-wide settings: `enabled` and `permission_policy`, for example `{"type": "auto"}`. Its `configs` list holds per-tool entries shaped `{"name": ..., "enabled": True}`. Setting `"enabled": False` in `default_config` turns `configs` into an allowlist, so only the tools you name and enable are available. This Python configuration gives a code reviewer three tools and nothing else:

```python
tools=[{
    "type": "agent_toolset_20260401",
    "default_config": {"enabled": False, "permission_policy": {"type": "auto"}},
    "configs": [{"name": n, "enabled": True} for n in ("read", "glob", "grep")],
}]
```

The reverse also works: with `"enabled": True` as the default, entries with `"enabled": False` switch off individual tools such as `web_search`.